**"Merge and join" and "Join fresh"**

"Merge and join" and "Join fresh" are the two choices offered to each person who signs in during the 30-day window of a Claude Enterprise domain claim. "Merge and join" brings existing chats, projects, files, and memory from the personal account into a new account in the Enterprise workspace. "Join fresh" starts a clean Enterprise account. An exception applies to organizations with HIPAA readiness or customer-managed encryption keys (CMEK) turned on: they can still claim the domain and people are notified as usual, but only joining fresh is possible and nothing from personal accounts moves over.